**A 400 with a blank code in the logs**

The first message to a plant-care chatbot works. Every second message fails, and the logging dashboard shows a 400 with an empty error-code column.

The bot uses message threads on the Claude API (Messages API beta, header `message-threads-2026-08-12`): a create request uploads everything, and continue requests send only new messages. Its request builder still attaches the system prompt to every call. Some requests with `thread` get a 400 that carries no `error_code`. Two examples are a continue request that includes `system` or `tools`, and one that has no `previous_message_id`.

On continue turns, leave `system` and `tools` out, since the thread keeps the values from the create request, and always name the prior response:

```json
"thread": {"type": "continue", "previous_message_id": "<previous id>"}
```

Error handling should also tolerate a missing `error_code`.